An agent that reconciles a charity's donation records runs for hours and uses two beta features to manage its context. Compaction summarizes the conversation, and context editing clears old tool results. After a move from Claude Opus 5.5 to Claude Opus 5.6, a summary ends mid-sentence and a donor total fetched earlier is gone.

The truncated summary traces to a low `max_tokens` (`maxTokens` in Java and PHP, `MaxTokens` in C# and Go). Claude Opus 5.6 writes longer compaction summaries than Claude Opus 5.5, and under a low limit a summary can be cut off or missing. The request should leave room for it.

The lost total traces to context editing. Claude Opus 5.5 gets a warning before old tool results are cleared, and Claude Opus 5.6 doesn't. The developer should check that the agent saves the results it needs in time.